A veterinary clinic network in Los Angeles wants an agent to draft the day's follow-up call list at 6:30 each morning. Its developer has written a loop that sleeps, checks the server clock and adds an offset by hand.

Claude Managed Agents replaces that loop with a scheduled deployment, which creates a session at each firing. The `schedule` has two parts to get right. `expression` is standard POSIX cron, five fields in the order `minute hour day-of-month month day-of-week`, and a minute is the finest granularity. `timezone` is an IANA identifier such as `"America/Los_Angeles"`.

```python
deployment = client.beta.deployments.create(
    name="Morning call list",
    agent=agent.id,
    environment_id=environment.id,
    async_tools={"type": "enabled"},
    initial_events=[
        {
            "type": "user.message",
            "content": [{"type": "text", "text": "Draft today's follow-up call list."}],
        },
    ],
    schedule={
        "type": "cron",
        "expression": "30 6 * * *",
        "timezone": "America/Los_Angeles",
    },
)
```

The Python SDK sends the required `managed-agents-2026-04-01` beta header on this call. Reading `schedule.upcoming_runs_at` in the response confirms that the expression parsed as intended.